A travel-booking assistant built on the Claude API looks up flights through a tool. The first request succeeds, but the follow-up that carries the flight data fails with a 400 `invalid_request_error`. The message contains:

```
`thinking` or `redacted_thinking` blocks in the latest assistant message cannot be modified
```

The developer first suspects the flight data. The cause is in the assistant message that came before it. When this error appears while continuing a conversation after a tool call, the application has altered the assistant's thinking blocks before sending them back. Thinking blocks are the `thinking` and `redacted_thinking` parts of Claude's reply. In this app, a cleanup step shortened the text of every stored message, including those blocks. The developer exempts the assistant message from that step, sends it back whole and unchanged, and appends the `tool_result` with the flights.